Each season, a fantasy-football advice app gets a revised rules summary that is sent along to Claude. The developer measured last season's text earlier and expected some way to submit the new one and be told how much it had grown.

The Claude API's `count_tokens` endpoint is stateless: it keeps nothing from earlier calls, so it has no previous version to compare against. Count each version in a call of its own and subtract. In the Anthropic Python SDK:

```python
from anthropic import Anthropic

client = Anthropic()
def count(text: str) -> int:
    return client.messages.count_tokens(
        model="claude-opus-5-6",
        messages=[{"role": "user", "content": text}],
    ).input_tokens

before = open("rules_old.md").read()
after = open("rules_new.md").read()
print(count(after) - count(before))
```

A positive result means the new summary uses more tokens. Counts are model-specific, so both calls use the ID intended for inference, here `claude-opus-5-6`.